# The Roles of the Model Context Protocol Project

The Model Context Protocol (MCP) project organizes its participants with a Contributor Ladder. The ladder names six roles: Contributor, Member, Maintainer, Core Maintainer, Lead Maintainer and Community Moderator. For each one it sets out what the role requires, what it grants, and how a person moves between roles. The ladder was adopted by SEP-2148, where SEP stands for Specification Enhancement Proposal, and it is changed by a Process SEP.

Two neighboring subjects fall outside the ladder. Authority between the roles is defined in MCP's Governance document. The roles that exist at the level of a group, namely WG Member, WG Lead and IG Facilitator (WG is Working Group, IG is Interest Group), are defined in the Working Groups and Interest Groups document.

Contributor, Member and Maintainer are the first three roles. The remaining three are entered in other ways:

- **Core Maintainer.** This role supplies technical leadership across the whole project and holds administrative rights on all repositories. A person reaches it by invitation, after sustained contribution as a Maintainer.
- **Lead Maintainer.** This is a founding role, held only by the founders and their successors. Its administrative rights extend to all repositories and to infrastructure as well.
- **Community Moderator.** Moderators enforce the Code of Conduct and handle incidents, using moderation tools on Discord and GitHub Discussions. The role runs as a parallel track beside the others, and a candidate must hold Member status.

A reader who wants to know what access a Core Maintainer has will find it in the ladder, while the question of that role's authority is answered in Governance.